**Our infra team adjusted IAM roles between my storage test and attaching the bucket. Does that matter?**

It can. For customer-owned storage on Amazon S3 in Enterprise Frontier Safeguards (beta), Anthropic repeats the **Test setup** checks the first time you select the bucket for a workspace and save. An earlier pass won't prevent a refusal if one of these has changed since then:

* a bucket setting
* the bucket's KMS key
* an IAM role
* an AWS organization policy

One more cause has nothing to do with your team's edits. Anthropic can also refuse the bucket when another Anthropic organization has used part of the setup. If your roles have fixed names, such as `anthropic-efs-ingest`, another organization's use of the same AWS account counts too.